Complaints arrive all day at an apartment-management firm, and a Python script must sort each into plumbing, electrical or noise. The reply is one word, and measurements at `low` effort still miss the speed target.

Turning off thinking on Claude's Messages API fits, because Claude then answers with no reasoning first. With the Python SDK and Claude Haiku 5.5:

```python
client = anthropic.Anthropic()

prompt = (
    "Classify this complaint as plumbing, electrical, or noise. "
    "Reply with the label only: The kitchen tap drips all night."
)

response = client.messages.create(
    model="claude-haiku-5-5",
    max_tokens=1024,
    thinking={"type": "disabled"},
    messages=[{"role": "user", "content": prompt}],
)

for block in response.content:
    if block.type == "text":
        print(block.text)
```

The loop walks `response.content` and prints only text blocks. To run on Claude Sonnet 5.5, the same call uses `model="claude-sonnet-5-5"` with `thinking={"type": "between_tools"}`. Both models accept their value only at `high` effort or lower, and tasks with several steps lose quality without thinking.